**"Research preview tunnel": how claude.ai marks one**

"Research preview tunnel" is the label for an MCP tunnel in claude.ai whose page matches at least one of three descriptions. The page carries a **Beta** badge, the page shows **Beta token**, or the page has no **Connect tokens** section. A single match is enough. If you already have a tunnel of this kind, read the guidance titled "Upgrading from research preview" first, ahead of other work with Claude Enterprise MCP tunnel releases.